An operations lead at a logistics firm wants an automated assistant to work out how to merge two warehouse teams. She is willing to read a proposal, but she does not want the assistant changing anything before she has seen it.

Plan mode in the Claude Agent SDK fits this need. In Python, it is switched on by setting `permission_mode="plan"` in `ClaudeAgentOptions`, the object that configures the agent:

```python
from claude_agent_sdk import ClaudeAgentOptions

options = ClaudeAgentOptions(
    model="claude-opus-5-5",
    permission_mode="plan",
)
```

With this setting, the agent writes a detailed plan but executes none of the actions in it, and it stops once the plan is created. The operations lead gets a proposal to read, and carrying it out takes a separate, later query without `permission_mode="plan"`.